**Disambiguation: the number "3.5" in Claude model documentation**

Searching Anthropic's model documents for "3.5" leads to two different places, and they are easy to confuse. Both are linked from the Claude Platform "Model cards" page, which lists system cards and model cards, the detailed documentation of Claude models.

**First meaning: a system card for two named models.** The Claude Haiku 3.5 and Sonnet 3.5 System Card documents those two models together. It lives at https://www-cdn.anthropic.com/c7822cdc35ad788ec87e14b3a9d45010f1f86c38.pdf, and among all entries on the "Model cards" page it alone links directly to a PDF file on www-cdn.anthropic.com.

**Second meaning: an addendum inside a generation document.** The Claude 3 Model Card, https://www.anthropic.com/claude-3-model-card, gives detailed documentation of the Claude 3 models and includes the latest 3.5 addendum.

**How to tell them apart.** The PDF names its models in the title. The Claude 3 Model Card names only a generation, a trait that it shares with two other documents: the Claude 2 Model Card (https://www.anthropic.com/claude-2-model-card) and the Claude 4 System Card (https://www.anthropic.com/claude-4-system-card).

**Near misses in the Haiku family.** Two later Haiku versions also end in ".5", and neither shares its card with a Sonnet model as Claude Haiku 3.5 does:

| Model | Document | Address |
|---|---|---|
| Claude Haiku 4.5 | Claude Haiku 4.5 System Card | https://www.anthropic.com/claude-haiku-4-5-system-card |
| Claude Haiku 5.5 | Claude Haiku 5.5 System Card | https://www.anthropic.com/document/claude-haiku-5-5-system-card |

A request for "the 3.5 addendum" is answered with the Claude 3 Model Card, and a request for "the Haiku 3.5 system card" is answered with the PDF shared with Claude Sonnet 3.5.